City/region level is the granularity Claude may derive from an IP address when a commercial-product user, for example on Claude for Work, asks for local results through web search; this is the optional use of location. Country/region level is what Anthropic infers by combining IP address with other signals; this is the mandatory use for security and anti-abuse, and it cannot be turned off.